**Q: I'm fairly new to this. My sandbox script attaches a file to a session and also refreshes a repo token. Will those keep working?**

Not from a `limited` cloud sandbox. In the Claude Managed Agents beta, adding a file to a session and rotating a repository's token are both restricted there. So is redeeming a fallback credit, which some Messages API requests do. All three return 400 when the key belongs to the session's organization, and 400 or 403 when it belongs to another organization, so changing keys does not help. The errors arrive in stages starting December 14, 2026. Plan to make these calls outside the sandbox even if your script currently succeeds.